The federation rule used by a GitHub Actions job running `ant apply` (the `ant` CLI command for Claude API resources as code) has two settings to get right. Enable it for one workspace only, the workspace recorded in the `claude-lock.json` lockfile; the Workload Identity Federation token exchange then works without a workspace ID. Its `subject_prefix` must also match the identity token's `sub` claim, which for a job declaring `environment: agents-prod` is:

```text
repo:<owner>/<repo>:environment:agents-prod
```